Projects, the public beta feature in which Claude coordinates related tasks as parallel threads, has a different entry point for Enterprise Standard and Chat seats. People with those seats select **Projects** in the sidebar at claude.ai. Their seat doesn't include Claude Code, which means the Code tab isn't available to them as a way in.